A freelancer sells a Python starter template for "chat with your document" apps. Out of habit, the template uploads every PDF once and passes its ID to Claude afterward. While writing the setup guide, she wants to state which variant fits HIPAA-eligible processing.

The upload step decides it. Uploading uses the Files API, and PDFs sent that way fall outside HIPAA eligibility. A developer who needs HIPAA-eligible PDF processing should send the file inline in the Messages API request, as base64-encoded data in a `document` block:

```python
import base64
import anthropic

with open("document.pdf", "rb") as f:
    pdf_data = base64.standard_b64encode(f.read()).decode("utf-8")

client = anthropic.Anthropic()
message = client.messages.create(
    model="claude-opus-5-6",
    max_tokens=1024,
    messages=[
        {
            "role": "user",
            "content": [
                {
                    "type": "document",
                    "source": {
                        "type": "base64",
                        "media_type": "application/pdf",
                        "data": pdf_data,
                    },
                },
                {"type": "text", "text": "Summarize this document."},
            ],
        }
    ],
)
```

This variant never calls `client.files.upload`.